**We were going to look at our pilot numbers once a month and leave it there. Is that the rhythm Anthropic recommends for retail AI pilots?**

A monthly look covers only half of it. Anthropic's Enterprise AI Transformation Guide for Retail recommends two cadences with different purposes: track pilot metrics weekly to catch issues early, and review them monthly to identify trends. It also advises adjusting the approach based on data rather than assumptions. The metrics in question are the ones agreed before launch, such as adoption, efficiency, quality, customer impact, revenue and margin, and satisfaction measures. According to the guide, this routine creates accountability while building confidence in the organization's AI initiatives.